An inventory tool for a bicycle shop saves a note for each supplier when the supplier is onboarded. After a network timeout the onboarding job retries, and the second attempt fails with HTTP `409`.

The notes are memories in Claude Managed Agents (beta): text documents of up to 100KB inside a persistent memory store. CreateMemory (SDK method `memories.create`) creates a memory at a `path`:

```http
POST /v1/memory_stores/{memory_store_id}/memories
anthropic-beta: agent-memory-2026-07-22
```

When the `path` is already occupied, the call returns `409` with `memory_path_conflict_error` instead of overwriting. The error includes `conflicting_memory_id`, the ID of the memory that holds the path.

The retry handler can read that memory with `GET /v1/memory_stores/{memory_store_id}/memories/{memory_id}` to see whether the first attempt landed. If the text needs changing, it sends a `POST` to that same URL (UpdateMemory) rather than creating again.